Letting curl pick the file name from the server does not work for Compliance API file downloads. These responses carry a Claude Enterprise file's name as `filename*` in `Content-Disposition`, and `--remote-header-name` (`-J`) does not read that form. Supply the name yourself, substituting an ID from a message's `files` array for `<file_id>`:

```bash
curl --fail-with-body -sS \
  "https://api.anthropic.com/v1/compliance/apps/chats/files/<file_id>/content" \
  -H "x-api-key: $ANTHROPIC_COMPLIANCE_ACCESS_KEY" \
  -H "anthropic-version: 2026-10-21" \
  --output "dashboard_mockup_v1.pdf"
```

The option doing that job is `--output`.